Claude Sheets, the spreadsheet built into Claude, is available in beta on five plans: Pro, Max, Ultra, Team, and Enterprise. The default differs between the two organization plans. Team plans have it on from the start, while Enterprise plans have it off until it is turned on in Organization settings > Artifacts. Work that Claude does in Claude Sheets counts toward your plan's usage limits, in the same way as the rest of your work with Claude.